A geological survey firm's field-guide plugin zips down to 90 MB, which its developer considers safely small. Unpacked, the map files occupy 260 MB, and the upload to the firm's Claude Enterprise organization is refused.

The Plugins API measures size twice. The request body may be up to 200 MB, and the uncompressed files together may also be up to 200 MB. This plugin passes the first test and fails the second, so at least 60 MB of unpacked content has to go; better compression would change nothing.

Two counts apply alongside the sizes. An upload holds at most 5,000 files, and one marketplace holds at most 1,000 plugins, a total that includes plugins the API does not list. Anthropic can raise those two count limits. An oversized body returns `413` with the error type `request_too_large`, while the other limits return `400`.